**Choosing permissions for a Claude Tag reporting script and a provisioning script**

A script that only lists and retrieves Claude Tag resources sends nothing but `GET` requests, while one that creates, changes or removes them sends `POST` and `DELETE`. In the beta Claude Tag API, offered only to Claude Enterprise organizations, the first script needs an Enterprise Admin API key with `read:claude_tag` and the second needs `write:claude_tag`. A script doing both jobs needs both scopes on its key. Whatever other scopes the key holds, they open none of these endpoints.